**I'm using Zoom Server-to-Server OAuth. Where do I see which scopes my token actually has?**

They come back in the token response itself. The scopes-architecture guide in the partner-built Zoom plugin for Claude, kept in Anthropic's knowledge-work-plugins GitHub repository, says that for Server-to-Server (S2S) OAuth the response carries a `scope` field next to the access token. Scopes are the permissions that limit which Zoom APIs a token can call, and they arrive as one space-separated string:

```javascript
const { access_token, scope } = tokenResponse.data;
console.log('Scopes:', scope); // "meeting:read user:read recording:write"
```

For S2S apps the scopes are configured on the app's "Scopes" tab in Zoom Marketplace, and the guide notes that the token includes all of the configured ones.